"What was Dana's ceiling before we bumped it?" Nobody at the food-delivery startup could answer after last month's outage, because the bot that lifted her Claude Enterprise allowance never saved the old number.

The fix is a lookup before the write. The Spend Limits API (Claude Enterprise organizations only) reports each member's effective limit, the cap that currently applies to them. Fetch it, store it, and only then raise the cap. In the Python SDK:

```python
client = anthropic.Anthropic()

rows = client.beta.organization.spend_limits.effective.list(
    user_ids=["user_01AbCdEfGh"], period=["monthly"]
)

for row in rows:
    if row.scope.type == "user":
        print(row.scope.user_id, row.amount, row.period_to_date_spend)
```

Every row has `scope`, `amount` and `period_to_date_spend`. An `amount` of `null` means unlimited and `"0"` means included usage only; money values are decimal strings in minor units, such as cents. The Enterprise Admin API key needs `read:spend_limits`. The saved value is what the rollback restores when the incident closes.